**Routing Python requests to Claude Opus 4.6 through US regions on Bedrock**

A Python application that wants US regional routing (CRIS) for Claude Opus 4.6 on Amazon Bedrock (`bedrock-runtime`) supplies two matching values: the region `us-west-2` when the client is created, and the model `us.anthropic.claude-opus-4-6-v1` when the message is sent.

```python
from anthropic import AnthropicBedrock

client = AnthropicBedrock(aws_region="us-west-2")
message = client.messages.create(
    model="us.anthropic.claude-opus-4-6-v1",  # Regional prefix
    max_tokens=256,
    messages=[{"role": "user", "content": "Hello, world"}],
)
```

This model needs an SDK release from before API version `2026-10-21`, which the requirement `anthropic[bedrock]<2` provides. The class that accepts `aws_region` is `AnthropicBedrock`.